To find out whether a user-installed mod is behind odd behavior in Claude Code, run a session without users' mods and see if the problem persists. A mod is a plugin with code that executes inside Claude Code. The test doesn't rule out an organization's own mods on v2.1.326 or later, because those keep running. The flag that launches this kind of session is `--safe-mode`:

```bash
claude --safe-mode
```